A person with little data experience may be unable to spot gaps in an AI's process, yet can still get help with Excel formulas or messy data that needs reformatting, since coding is something AI does well. The way in is to share the question or idea and ask what a solution might be. Asking for explanations at each stage keeps the process and the end result understandable. Claude Academy's Claude 101 course compares this to working with a data analyst on your own team.